# Finding where Claude Tag's model defaults are managed

An admin looking for Claude Tag's model defaults can follow a link from the Models admin page, provided the organization is an Enterprise organization with Claude Tag connected. The link sits in the Claude Tag row on that page. The release notes for Claude Code 2.1.319, dated November 6, 2026, listed the row as an addition.